**Three Claude Artifacts Examples Compared**

Anthropic's Artifacts page organizes its tools around three uses and gives three examples. An artifact is anything Claude makes for a user, such as a deck, design, or document.

| | QBR deck | Campaign | Onboarding guide |
|---|---|---|---|
| Made with | Claude Slides | Claude Design | Claude Docs |
| Starting material | Salesforce data | Numbers in Intuit QuickBooks | A benefits deck and process docs in Google Drive |
| Result | An editable deck | A promotion plan, branded assets from Canva, and a send staged in HubSpot | A guide that keeps one link |

The examples differ in what the user does afterward. The QBR deck is ready to edit, and it runs from the number against target to top wins, top risks, and next quarter's plan. In the campaign, the HubSpot send is staged, and the user decides what goes out and when. The onboarding guide is maintained over time: after the benefits deck changes, the user asks Claude to update the guide, and everyone keeps the same link.

Each of the three uses lists more tools than any one example employs. Showing numbers covers Claude Slides, Claude Dashboards, and Claude Motion. Pitching and launching an idea covers Claude Design, Claude Docs, Claude Slides, and Claude Motion. Keeping a team aligned covers Claude Docs, Claude Dashboards, and Claude Slides.